Centralized management, an admin feature for Claude that places a parent organization above a company's Claude Enterprise and eligible Claude Platform organizations, has left beta. Anthropic's Claude changelog announced that it is now generally available and that it comes with support for more than one identity provider per company. The changelog entry is addressed to IT and admins.